`bitmovin-encoding-vod`, a skill in the Bitmovin plugin for Claude, guides a user through creating and starting a Bitmovin VOD (video on demand) encoding. Its listed choices are H.264 per-title, H.264 fixed ladder, AV1 per-title for UGC (user-generated content), H.264 hardware-accelerated sports clips, and a custom-built template.